**One instruction for many different documents**

Aiko builds internal tools for a museum. Her Python Model Context Protocol (MCP) server, written with FastMCP, offers a reusable instruction that reformats a catalog entry, but the entry's id is hard-coded. She edits the code each time a curator wants a different document handled.

Her instruction is an MCP prompt, a pre-built set of messages that clients request and send to Claude, and FastMCP prompts accept parameters. A parameter is declared as a typed argument of the prompt function, with a `Field` description explaining what it holds:

```python
@mcp.prompt(
    name="format",
    description="Rewrites the contents of a document in Markdown format",
)
def format_document(
    doc_id: str = Field(description="Id of the document to format"),
) -> list[base.Message]:
    # Return a list of messages
```

Here `doc_id` is a string, and its description identifies it as the id of the document to format.